**Q: I've seen two PR Steward comments about our repository's monthly spend limit, one saying "hasn't started" and one saying "paused". Do I handle them the same way?**

The first step is shared and the second differs. In both cases the GitHub repository has reached its monthly spend limit for PR Steward, the Claude Code feature that works on pull requests. Either ask an Owner of your Claude organization to raise the limit, or wait for the first of the month (UTC).

What comes after that depends on the wording:

- `PR Steward hasn't started: this repository has reached its monthly spend limit`: comment `@claude steward`.
- `PR Steward is paused on this pull request: this repository has reached its monthly spend limit`: push to the pull request or comment on it.